**Editing a CMEK config with AWS credentials**

AWS credentials, rather than a bearer API key, authenticate the curl example below: SigV4 signing with the string `aws:amz:$AWS_REGION:aws-external-anthropic`, the access key pair, and a session token header. An `anthropic-workspace-id` header carries `$ANTHROPIC_AWS_WORKSPACE_ID`. This is how the partial-update endpoint for external key configs, Update External Key, is reached on Claude Platform on AWS.

```bash
curl https://aws-external-anthropic.$AWS_REGION.api.aws/v1/organizations/external_keys/$EXTERNAL_KEY_ID \
    --aws-sigv4 "aws:amz:$AWS_REGION:aws-external-anthropic" \
    --user "$AWS_ACCESS_KEY_ID:$AWS_SECRET_ACCESS_KEY" \
    -H "x-amz-security-token: $AWS_SESSION_TOKEN" \
    -H "anthropic-workspace-id: $ANTHROPIC_AWS_WORKSPACE_ID" \
    -H 'Content-Type: application/json' \
    -H 'anthropic-version: 2026-10-21' \
    -d '{"display_name": "prod-us-key"}'
```